A hotel group wants Claude silent across its operations Slack workspace, apart from one channel for the revenue team. The developer's config tool assumes that a channel value always overwrites the workspace value, and she is about to paste the workspace's instructions into that channel so they aren't lost.

That assumption does not match Claude Tag, which is Claude answering mentions as a teammate in Slack. Every Claude Tag setting has an inheritance rule of its own. Whether Claude is on can differ at the channel: a channel can turn Claude on while its workspace keeps Claude off. Instructions behave differently, because a channel's instructions add to its workspace's.

Using the Claude Tag API (beta, Claude Enterprise organizations only), she keeps Claude off for the workspace, turns it on for the revenue channel, and stores just the revenue-specific instructions there. Copying the workspace text is unnecessary.